**Our team wants to run Claude Managed Agents on our own servers. Is there a setting I switch on, or do I need someone's approval?**

Self-hosted Claude Managed Agents is available on request, and the people to ask are your Anthropic account team. Contact them to request access.

Check one thing before you write to them. You may already belong to a Claude Console organization that has access. If so, you don't need a new request: sign in to the Claude Console at https://platform.claude.com and switch to that organization. Being signed in under a different organization won't help, so confirm which one is selected after you sign in.